Learners in a driving theory app tap an answer to see its origin: highlighted words for the instructor's text notes, a page jump for the PDF handbook. The developer keeps a side table recording which format each document had.

Citation objects from the Claude API already say so through their `type`. Plain text produces `char_location`, and a PDF produces `page_location`:

```json
[
  {
    "type": "char_location",
    "cited_text": "Stop fully at a red light.",
    "document_index": 0,
    "document_title": "Instructor Notes",
    "start_char_index": 0,
    "end_char_index": 26
  },
  {
    "type": "page_location",
    "cited_text": "Check mirrors before signaling.",
    "document_index": 1,
    "document_title": "Handbook",
    "start_page_number": 4,
    "end_page_number": 5
  }
]
```

`start_char_index` counts from 0, while `start_page_number` counts from 1. Both `end_char_index` and `end_page_number` are exclusive, so the first citation covers characters 0 through 25 and the second covers page 4 alone. The tap handler can branch on `type` directly.